**Moving an order lookup from one product to another**

A developer at a furniture retailer has a support bot that checks delivery status by calling her own function. It runs on the Messages API, and she now wants the same lookup in an agent built with Managed Agents. She assumes she can wire it up identically.

Both products on Claude Platform let Claude call functions that a developer defines, but usage differs. With the Messages API, she lists the tool in the request's `tools` parameter and sends each outcome back as a `tool_result` block. With Managed Agents, she declares the tool on the agent itself and gives it the `type` `"custom"`. When Claude wants the delivery status there, the call reaches her application as an `agent.custom_tool_use` event. Her new code therefore has to watch for that event.